An engineer on a product team watches a dashboard flag one of her company's AI assistants as performing badly. The number says something is wrong, so she edits the instructions by hand and hopes. League, the healthcare software company, had this problem with the AI agents built into the member experiences it ships. An internal system scored each agent, but as CEO Dan Galperin put it in Anthropic's customer Q&A with League, "The score tells you if something is off, but it doesn't tell you how to fix it." Asked for the hardest problem his engineering team had handed Claude, Galperin named the fix: a system, built with Claude, that reads the scores and rewrites the prompt itself. He said the manual guesswork was gone, and a failing agent now gets its prompt rewritten automatically.